# Postmortem: a late scan verdict that our plugin dashboard never showed

**System.** An internal dashboard built on the Plugins API, which is available to Claude Enterprise organizations only. It calls `GET /v1/organizations/plugins` with an Enterprise Admin API key that holds the `read:plugins` scope.

**What happened.** A plugin first appeared with `content_scan.status` set to `processing` and `assessment` set to `null`. The scan later finished with an assessment of `fail`, meaning it found something that blocks use. The dashboard kept showing the scan as in progress.

**Cause.** The refresh job reprocessed a plugin only when `updated_at` had moved. That timestamp changes when the served version changes, when the plugin becomes pinned, and normally when a new version is stored. A change to `content_scan` alone leaves it untouched, as do installation settings and shares. A waiting version moves it on becoming the served version, and not necessarily at the time it is stored.

**Fixes.**

1. The job now reads `content_scan` for every plugin on every run. The list response is enough, because `content_scan`, `reach`, `components`, `display_name`, `description`, and `manifest_version` all describe the served version, the one members receive.
2. The display separates three states that lack an assessment: a `null` `content_scan` (never scanned), `processing` (still running), and `errored` (no result can be reported).
3. For `completed` scans it shows `pass`, `warn`, `fail`, or `unknown`. `unknown` means no verdict. `warn` means a finding that does not block use, or a failed scan that was allowed in claude.ai.

**Remaining limit.** When a version has several scans, the API reports the newest completed one, if there is one. A later scan that is `processing` or `errored` does not replace it, so the dashboard does not show that later scan.